**What a custom launcher changes in Claude Code**

A custom launcher is a script of your own placed at `~/.local/bin/claude` on macOS or Linux, replacing the symlink that the Claude Code native installer manages. It has two side effects. First, Claude Code retains every installed version on disk, since it has no way to know which one your script depends on. Second, the diagnostic command `claude doctor` flags the file, reporting that the launcher `was not created by the native installer`.